`include_archived` is an optional boolean query parameter of List Tunnel Certificates (`GET /v1/tunnels/{tunnel_id}/certificates`) in the Claude API. It controls whether archived certificates appear in the results and defaults to false, so a plain request leaves them out. The endpoint belongs to the Tunnels API, a research preview that requires the `anthropic-beta: mcp-tunnels-2026-06-22` header and may change without a deprecation period.